**Support reply: "Half of my translations never came back"**

Hello,

Thanks for the report about the two translation jobs you sent through the Message Batches API on the Claude API. Each job is a Message Batch, a set of Messages requests processed asynchronously. The missing items in both jobs never reached the model, but for different reasons.

In the first job they carry the result type `canceled`. A user canceled the batch, and these requests had not yet been sent to the model when that happened. In the second job they are marked `expired`, which means the batch reached its 24-hour expiration before they could be sent. You aren't billed for requests of either type.

You can see the split for yourself. Open the Console page at https://platform.claude.com/workspaces/default/messages/batches, or call the retrieval endpoint, `messages/batches/retrieve`. A retrieved batch reports its `processing_status` along with `request_counts`, an object that counts the requests still processing and those with each result type. The `canceled` and `expired` entries there are the numbers you're after.

You also asked whether other jobs were affected. This loop, written with the Anthropic Python SDK, prints the batches in your Workspace:

```python
import anthropic

client = anthropic.Anthropic()

for message_batch in client.messages.batches.list(limit=20):
    print(message_batch)
```

The list endpoint returns its results in pages, but you don't have to request them yourself. The SDK fetches further pages as the loop needs them, so the iteration carries on past the first page.

Best regards,
Platform Support